"`max_tokens` must be greater than `thinking.budget_tokens`" opens a 400 `invalid_request_error` that the Claude API returns for extended thinking, the deprecated fixed-budget setting on earlier Claude models. It means that the budget equals or exceeds `max_tokens` while interleaved thinking (thinking after tool results) isn't in effect. With interleaving in effect, this error doesn't appear. Either side of the comparison can move. For a request with both values at 4,096, raising `max_tokens` to 8,192 works, and so does lowering `budget_tokens` to 2,048. A lowered budget still has to be 1,024 or more.